A marketing agency's developer wants to group cloud conversations by the recurring Cowork job that launched them, with each group labeled by job name.

The Compliance API for Claude Enterprise offers part of this. A remote session's `scheduled_task_id` (prefix `trig_`) is the ID of the scheduled task whose run started the session. The list endpoint, `GET /v1/compliance/apps/sessions/remote`, has no `scheduled_task_id` filter, so he groups the results in his own code.

Several limits shape the design. The task might no longer exist. The field is `null` when no task is recorded, even if a task started or ran in the session, so `null` does not prove that a person launched it. A run that continues an existing session leaves the value unchanged. No session field carries the task's name or schedule, so the labels cannot come from session data.